**When the identity provider falls short of the OAuth requirements**

Microsoft Entra ID offers no dynamic client registration, so a remote MCP server can't name it as the authorization server for the Claude Office add-ins on a third-party platform. Users can still sign in through such a provider. The add-in opens an authorization endpoint in the browser, the endpoint redirects to the identity provider, and the server behind it returns the browser to the redirect URI and issues tokens. That intermediary is a compliant authorization server you run, on the MCP server's origin or another, named in the MCP server's protected-resource metadata if any is published.